# What a Prompt Evaluation Starts With

A prompt evaluation measures how well a prompt performs when it is sent to Claude through the Claude API. A custom evaluation workflow begins with two pieces of work in order: writing a prompt, and then generating test data that shows how well that prompt does.

The test data is called an evaluation dataset. It holds the inputs that get fed into the prompt. Each pairing of a prompt with an input is run, and the results of that run are analyzed.

Claude Academy's "Building with the Claude API" course illustrates this with a prompt that helps users write code for AWS use cases. Three kinds of output are in scope: Python code, JSON configuration files and regular expressions. The central requirement concerns the shape of the answer. When a user asks for help with a task, the reply should be clean output in one of those three formats, carrying no extra explanations, headers or footers.

Version 1 of the prompt is a short Python f-string with one slot for the task:

```python
prompt = f"""
Please provide a solution to the following task:
{task}
"""
```

The dataset supplies the tasks. It is an array of JSON objects, and every object has a "task" property that describes what Claude should accomplish:

```json
[
  {
    "task": "Create a Python function to extract the AWS account ID from an ARN"
  }
]
```

Further objects of the same shape follow the first, one for each input to test.